While reviewing a pull request for a bookstore's assistant integration, Keiko leaves a comment: if shoppers wander off mid-conversation, who deletes all those abandoned carts?

SEP-2567 (created 2026-03-11, status Final), which replaces Model Context Protocol (MCP) sessions with explicit state handles (server-minted IDs passed between tool calls), acknowledges the risk. The model might forget to call a cleanup tool such as `destroy_basket()`, and state would leak. The proposal's answer is a documented durability policy, which makes explicit the TTL-based expiry that MCP servers already rely on. Its non-normative server guidance puts the policy in the description of the `create_*` tool, where the model can see it:

```text
returns a basket_id; baskets expire after 24h idle
```

Keiko asks the author to enforce that expiry on the server, state it in the `create_basket()` description, and treat `destroy_basket()` as an optional extra.